**Budgeting a month of team analyses**

Priya manages Claude for a publisher with twelve departments. She wants a usage write-up for each one this month and needs to know whether that costs extra. She has already started several: six finished, two are still waiting or running, and one failed.

On Claude Enterprise, smart reports analyze how a team uses Claude, once they are turned on in the organization's settings. Each organization can run up to 10 smart reports per month at no charge. Reports that are queued or in progress count toward the limit, and reports that fail don't. Priya has therefore used eight: six finished plus two unfinished, with the failed one excluded. Two remain. Because the allowance belongs to the whole organization, twelve departments won't all fit within one month's 10 free reports, so she should pick which teams go first.